**Worked example: matching a team's requests to Ory Agent Plugin skills**

A development team uses Claude Code with the Ory Agent Plugin, Ory's plugin from the Claude plugin marketplace. Its six listed skills are ory-auth-setup, ory-build-agent, ory-build-integration, ory-contribute-integration, ory-e2b-sandbox and ory-local-dev. Four requests come up during the week.

**Request one.** A developer wants an Action webhook handler in the team's own application. That handler is an Ory Network integration, so ory-build-integration applies. The skill wires it in using the template patterns from ory/integrates.

**Request two.** Another developer has an idea for a new Ory Network integration and wants to contribute it back to Ory. The match is ory-contribute-integration, which authors the integration as a contribution to the public ory/integrates repository.

**Request three.** The team is writing its own AI agent on the Claude Agent SDK. The agent should authenticate its user, authorize each tool call against Ory Permissions, and keep a record of structured activity. The ory-build-agent skill covers all three by placing `@ory/argus` directly into the SDK.

**Request four.** Some teammates run Claude sessions and others run Codex or Gemini, and they want those sessions inside an E2B (e2b.dev) sandbox. The ory-e2b-sandbox skill scaffolds a sandbox template that has @ory/claude-code preinstalled at boot. Ory auth then gates every Claude, Codex, Gemini, OpenClaw or OpenCode session that runs in the sandbox.

The four requests use four skills, leaving ory-auth-setup and ory-local-dev from the list of six.